**Q: Heard Claude Code has a command for preserved thinking. What is it, and what if my team uses a different coding agent?**

Run `claude update` first. Then, in the repository that builds your requests, give Claude Code this prompt:

```text
/claude-api preserved-thinking-migration
```

With another agent, hand it Anthropic's guidance titled "Change tools or instructions without failing the prefix check", and ask it to fix every place where your code changes `system`, `tools`, or an earlier message between requests.

Those are the spots that matter because, on models with preserved thinking such as Claude Opus 5.6 and Claude Sonnet 5.5, a thinking block is tied to everything before it. A change there fails the prefix check, and the request can get a 400 error.